**Two look-alike scopes on the Permissions tab**

When you review scopes for a Linked billing app (Claude Platform, beta), the **Permissions** tab should show `billing:attribution` switched on under **Billing**. You may notice another entry with a similar name there. That one is deprecated, and taking it off the app is permanent, so don't treat its removal as something you can reverse later. The deprecated entry is `org:billing_attribution`.